The MCP Financial Services Interest Group (FSIG) is open to anyone, but it names one kind of contributor that it especially welcomes: people from regulated institutions. The group values them because they can bring real-world deployment constraints to its discussions of the Model Context Protocol (MCP) and can help drive proposals forward.